Before each webinar, Mei's support inbox at a software training company filled with messages from attendees on all sorts of browsers. She asked the front-end team whether the page could warn people up front, before the meeting even started loading.

In the Zoom Meeting SDK for Web, `ZoomMtg.checkSystemRequirements()` checks browser compatibility and is meant to be called before initializing. The Zoom Meeting SDK Web skill, in the partner-built Zoom plugin of Anthropic's knowledge-work-plugins repository, shows it in use. The example logs the result, then looks at two flags under `browserInfo`, and shows an alert only when the browser is neither Chrome nor Firefox:

```javascript
const requirements = ZoomMtg.checkSystemRequirements();
console.log('Browser info:', JSON.stringify(requirements));

if (!requirements.browserInfo.isChrome && !requirements.browserInfo.isFirefox) {
  alert('For best experience, use Chrome or Firefox');
}
```

The alert recommends a browser and does not block anyone from continuing.